**Q: Is Enterprise Frontier Safeguards generally available yet? I also need to tell procurement which contract governs it.**

Not yet. Enterprise Frontier Safeguards (EFS) on Claude Platform on AWS is a beta feature, so describe it that way to procurement.

On the contract side, EFS is offered under the agreement your company has with Anthropic. Examples of the terms involved are the Internal use only terms, the Commercial Terms of Service (https://www.anthropic.com/legal/commercial-terms), and the Service Specific Terms (https://www.anthropic.com/legal/service-specific-terms). Those three are examples of what your agreement can include, so have procurement check which ones your organization has actually signed or accepted.